Checking an organization's APIs without changing anything

Dariela leads a support engineering team at a logistics company. When a customer reports a failing integration, she wants to look at recent traffic, open incidents and the relevant spec from inside Claude. She does not want a tool that could alter any of those records while she investigates.

Her company uses Treblle, so the Treblle plugin in the Claude plugin marketplace fits this need. Its listing describes it as "Read-only access to your Treblle APIs, requests, endpoints, customers, incidents, specifications, and governance reports." Read-only means the plugin can view that data and does not write to it. The seven kinds of data cover what Dariela needs, including the requests, the customers and the incidents. To get it, she opens the Treblle listing in the marketplace and selects "Add to Claude," which opens in a new tab.